`LSP` is a Claude Code built-in tool that gives Claude code intelligence by way of language servers. With it, Claude can jump to definitions, find references, and report type errors and warnings. To refer to this tool in a permission rule, a subagent tool list or a hook matcher, write the exact string `LSP`.